After finishing the guided demo in Anthropic's Agent SDK workshop (anthropics/agent-sdk-workshop), a support team lead named Grace moves to a breakout exercise and copies her tool names over. The breakout agent can't find them.

The prefix differs between the two. MCP tools in the Claude Agent SDK are named `mcp__{server_key}__{tool_name}`, where the server key is the dict key in `mcp_servers={...}`. In the guided demo that key is `"research"`, set in `build_options()` in `agent.py`, so the demo's tools are `mcp__research__*`. In the breakouts the key matches the category name instead: `"support"` gives `mcp__support__*`.

Grace's fix, in a breakout whose category is `"support"`, is to list tools in `allowed_tools` under the `mcp__support__` prefix and drop the `mcp__research__` names that belong to the demo.